One added line is all the maintainer of a stargazing chat app has time for. Conversations run long, each turn resends the history, and she wants Claude to stop reprocessing it from scratch.

Prompt caching on the Claude Messages API covers this, and the easiest way to enable it is automatic caching: `cache_control` at the top level of the request body. With the Python SDK:

```python
client = anthropic.Anthropic()

response = client.messages.create(
    model="claude-opus-5-6",
    max_tokens=1024,
    cache_control={"type": "ephemeral"},
    system="You help amateur astronomers plan observing sessions.",
    messages=[{"role": "user", "content": "What should I look for tonight?"}],
)
```

The system applies the cache breakpoint (the point up to which the prompt is cached) to the last cacheable block and moves it forward as the conversation grows. If she later wants to choose exactly what gets cached, the other route is explicit cache breakpoints: `cache_control` on at least one individual content block.